**Q: To stop Claude Code's auto mode from blocking our internal domain, I have to hand-edit a JSON settings file, right?**

Not in the CLI. Run `/permissions` and select the **Auto mode** tab. From there you can add an `autoMode.environment` entry (a destination the auto mode classifier should trust, like your internal domain) or an `allow` rule for a command. Claude Code saves changes made on the tab to `~/.claude/settings.json`. The tab appears only when auto mode is available to your session.

The desktop app is the exception, since its `/permissions` has no **Auto mode** tab. In a local, WSL, or SSH session there, edit the `autoMode` block in `~/.claude/settings.json` on the machine or WSL distribution where the session runs.